An application that works with Claude Opus 5 may need to look up the model's limits and capabilities from code rather than have a person check them. Claude Platform provides a programmatic way to make that lookup for `claude-opus-5`, the legacy Opus model released July 24, 2026. The interface for this kind of query is the Models API.